# Design note: what a self-hosted Claude Code session gets by default

In a self-hosted environment, in public beta on Team and Enterprise plans, a runner process on your Linux or macOS host executes Claude Code cloud sessions. Two defaults call for a decision: one piece is missing, and another arrives without being configured.

**Missing: the prompt to push.** A `Stop` hook runs when Claude finishes responding. Anthropic-hosted sessions have one that prompts Claude to commit and push its work, while the runner doesn't install any. A session that ends with uncommitted changes then leaves them only on the runner's disk, and **Create PR** in claude.ai/code remains inactive until the branch is on the remote.

The remedy has two parts, both on the runner host. Anthropic's reference shell script, which nudges Claude once per turn about uncommitted changes or unpushed commits, is saved as an executable at `~/.claude/hooks/stop-hook-nudge.sh`. This block is merged into `~/.claude/settings.json`, a file the runner seeds into each session:

```json
{
  "hooks": {
    "Stop": [
      {
        "hooks": [
          {
            "type": "command",
            "timeout": 10,
            "command": "\"$CLAUDE_CONFIG_DIR/hooks/stop-hook-nudge.sh\""
          }
        ]
      }
    ]
  }
}
```

**Present: Claude Code Remote.** Anthropic's control plane attaches this MCP server to cloud sessions, giving Claude tools for cloud scheduled tasks, other cloud sessions, additional repositories, and pull request activity. Rules under `permissions.deny` take its tools away. A team that prefers the server never connect uses `deniedMcpServers` instead, with a `serverName` entry for each of the three names and no `mcp__` prefix: `Claude_Code_Remote`, `claude-code-remote`, and `bf7c680d-5fdc-5ef4-b4a0-abadb619bf0a`.